Open one shell in the deployment directory of a Claude Enterprise MCP tunnel install on Docker Compose, and stay in it until the work is finished. The edit comes first. After it, a second Compose project comes up in two stages, with its proxy ahead of its tunnel client. Testing that new project follows, and only then is the original project stopped. These five actions, done in that sequence in a single shell, make up the procedure for applying a change with no gap, which keeps a single host serving throughout.